# Before and after: converting an ordinary Python batch to extended output

A novelist's tool drafts single chapters through the Message Batches API. The author now wants a book-length draft in one response. That calls for extended output, a beta feature offered only through the Message Batches API, which allows up to 300,000 output tokens on models that have a batches ceiling in the output limits table.

**Before.** The script imported its types from `anthropic.types.message_create_params` and `anthropic.types.messages.batch_create_params`, called `client.messages.batches.create`, and used `claude-opus-5-6`.

**After.**

```python
import anthropic
from anthropic.types.beta.message_create_params import MessageCreateParamsNonStreaming
from anthropic.types.beta.messages.batch_create_params import Request

client = anthropic.Anthropic()

message_batch = client.beta.messages.batches.create(
    betas=["output-300k-2026-03-24"],
    requests=[
        Request(
            custom_id="long-form-request",
            params=MessageCreateParamsNonStreaming(
                model="claude-opus-5-5",
                max_tokens=300_000,
                messages=[
                    {
                        "role": "user",
                        "content": "Write a complete novel about a lighthouse keeper's family across three generations.",
                    }
                ],
            ),
        ),
    ],
)
```

**What changed, and why:**

1. Both imports moved to the `anthropic.types.beta` modules, and the call moved to `client.beta.messages.batches.create`.
2. The `betas` argument sends the header `output-300k-2026-03-24`, which lifts the `max_tokens` cap from 128,000 to 300,000.
3. The model became Claude Opus 5.5. On Claude Opus 5.6 and Claude Sonnet 5.6, a request for more than 128,000 output tokens fails even when the header is present, and the error might stay hidden until the batch ends.

**What did not change.** Extended output is billed at standard batch pricing.

**What to reschedule.** One 300,000-token response can take over an hour to generate, so the author's tool has to plan these batches around the 24-hour processing window.